**Is there a separate "run" call to kick off a Managed Agents session, and another one for follow-up instructions?**

The same mechanism covers both. In Claude Managed Agents (beta), you send `user.*` events, which start the session's work and steer it as it progresses. A `user.message` is the one that starts or continues the agent's work, and its `content` is a list of blocks. In Python:

```python
client.beta.sessions.events.send(
    session.id,
    events=[
        {
            "type": "user.message",
            "content": [{"type": "text", "text": "Summarize the repo README"}],
        },
    ],
)
```

Send another `user.message` the same way when you have more for the agent to do. Open the session's event stream before sending, since a stream delivers only events emitted after it opens.